**Closing the pods' direct route to Anthropic after adding a forward proxy**

An operator who moves a live Claude Enterprise MCP tunnel onto an HTTP forward proxy still has one route to close afterward: the path by which the pods reach Anthropic directly. On Helm, listing the forward proxy under `mcpServers` in the chart's egress policy leaves that path for a later step. Removing it takes a separate edit, the second egress policy change, which is required whenever the forward proxy was added under `networkPolicy.egress.mcpServers` on a stack that is already running.